Pressing Enter without pasting a token creates nothing in the command below, because the test `[ -n "$TOKEN" ]` guards the `kubectl` call. With a token entered at the `read -rs TOKEN` prompt, you get a fresh Secret for a Helm install of a Claude Enterprise MCP tunnel whose connect token Secret you manage yourself.

```bash
(
  printf 'Connect token: '; read -rs TOKEN; echo
  [ -n "$TOKEN" ] && printf %s "$TOKEN" |
    kubectl -n mcp-tunnel create secret generic "tunnel-connect-$(date +%Y%m%d%H%M)" \
      --from-file=connect-token=/dev/stdin
)
```

Replace `mcp-tunnel` if your install has another name. The output reports the Secret's name: `tunnel-connect-` followed by the result of `date +%Y%m%d%H%M`.